# The Deprecated state in the Model Context Protocol specification

The Model Context Protocol (MCP) specification retires features under a feature lifecycle and deprecation policy, defined in SEP-2596. A feature in the Deprecated state still belongs to the specification, but it is scheduled for removal. Two expectations follow from that state. New implementations SHOULD NOT adopt the feature, and existing implementations SHOULD migrate before the feature's earliest removal.

"Earliest removal" has a narrow meaning. It is the point at which a Deprecated feature becomes eligible to be removed. The removal itself is a decision that the Core Maintainers take during release preparation, and it may come later than the earliest removal.

The specification gathers the features that are currently Deprecated in a Deprecated Features registry. In specification revision `2026-07-28`, the registry has six entries:

1. Roots
2. Sampling
3. Logging
4. Dynamic Client Registration
5. The Sampling `includeContext` values `"thisServer"` and `"allServers"`
6. The HTTP+SSE transport

Each row records the SEP or pull request behind the deprecation, the revision in which the feature was deprecated, a migration path and the earliest removal. The registry is a derived view. It is kept consistent with the per-feature deprecation notices and the changelog entries, and those are the normative records.

A second part of the registry, titled Removed, is empty as of revision `2026-07-28`, because no feature has yet been removed under the policy. When a removal happens, the feature's row moves from Deprecated to Removed and gains a link to the changelog entry that records the removal.